**A pre-screened patient census for cardiologists**

Patients whose heart failure or valvular disease, among other conditions, could be managed better appear on a census that AI has already screened. For these patients, relevant medical and historical context is presented and balanced with evidence-based appropriateness criteria. This is what cardiologists see on logging into Qualified Health's Claude-powered platform at the Sealy Heart and Vascular Institute, part of the University of Texas Medical Branch (UTMB).